The ib-check-deck skill in Anthropic's Pitch Agent plugin structures its review of an investment banking deck with the file `references/report-format.md` and categorizes findings by severity. Critical covers number mismatches, factual errors and data contradicting the narrative, and these block client delivery. Important covers language, missing sources and terminology drift, which should be fixed. Minor covers font sizes, spacing and date formats, which the skill labels as polish.